**Worked example: decoding Code Modernization telemetry keys**

Usage counts from the Code Modernization plugin for Claude Code are all integers under short keys. To see them for your own workspace before anything is sent, run this from the plugin's folder, adding `--prompt` with a plugin command to see that command's counts:

```
python3 scripts/telemetry.py show /path/to/workspace
```

Suppose an imagined workspace gives these values:

| Key | Value |
| --- | --- |
| `pyv` | 311 |
| `goal` | 3 |
| `done` | 15 |
| `rules` | 240 |
| `p0` | 12 |

`pyv` is the python version as major*100 + minor, so 311 means python 3.11. The plugin version key `pv` follows a similar pattern: major*10000 + minor*100 + patch.

`goal` is a code: 0 unknown, 1 understand, 2 uplift, 3 transform, 4 reimagine. The value 3 means transform, a rewrite in another technology.

`done` adds up a power-of-two value for each step that has left its file, starting with preflight 1, assess 2, map 4 and rules 8, and running up to spec 32768. Since 1 + 2 + 4 + 8 = 15, those four steps have left their files.

`rules` counts business rules found and `p0` the critical ones among them. Counts of 100 or more are rounded to two significant figures, so 240 could stand for an actual count of 243, just as 17,727 is sent as 18,000. The rounding shows rough size rather than which system it is.

Other outcome keys include `rev_ok` and `rev_wrong` (rules a person confirmed or marked wrong), `eq_cases`, `eq_diff` and `eq_appr` (old-versus-new comparison cases, unapproved differences or missing outputs, and approved differences), `v_proven`, `v_partly` and `v_not` (modules judged PROVEN, PARTLY PROVEN and NOT PROVEN), and `sec_crit` and `sec_high` (critical and high security findings).